Every Monday, a budget analyst at an agency that uses Claude for Government copies numbers from the Analytics page into her team's spreadsheet by hand. She wants them to arrive in the reporting tool without retyping.

The Analytics API in Claude for Government fits this job. It is a read-only HTTP API, in beta and off by default, meant for organization owners and the teams who need usage and estimated cost in their own tools. It returns the organization's token usage and estimated cost by day, hour, member, product, or model. The figures come from the same metering as the Analytics page she has been copying from. A developer on her team can request `/gateway-api/v1/organizations/analytics/usage` for tokens and `/gateway-api/v1/organizations/analytics/cost` for estimated cost, then load the returned rows into the reporting tool. Because the API only reads, it changes nothing in the organization.